**We're moving our Claude Code self-hosted runners behind a self-hosted Agent Proxy. They already use `--proxy-authorization-file` for the corporate proxy. Do I just add the Agent Proxy URL on top?**

Adding it on top stops the runner from starting. A proxy-authorization flag, either `--proxy-authorization-file` or `--proxy-authorization-command`, can't be combined with `--agent-proxy-url` or that flag's environment variable. The runner detects the combination before it contacts your proxy or the control plane and refuses to start.

Behind an Agent Proxy, take the proxy-authorization flag out and give the runner a direct path to the Agent Proxy. The proxy-authorization flags exist in Claude Code v2.1.238 or later, and self-hosted environments are in public beta on Team and Enterprise plans.